**A customer left the key field blank and the host paid**

Gareth sells a code-review service where each customer pastes in their own Anthropic API key. He notices usage on his own account from a customer who submitted only spaces in that field.

With the Claude Agent SDK, a session can run on one of the host's credentials instead of the tenant's key. This can happen when the tenant's key is empty or whitespace-only, or when a credential such as `ANTHROPIC_AUTH_TOKEN` ranks higher in authentication precedence. Gareth should refuse a blank key before calling `query()` and set `ANTHROPIC_API_KEY` to the tenant's key in `env`. In TypeScript it goes after the `...process.env` spread:

```typescript
if (!tenantKey.trim()) throw new Error("API key is required");

const env = { ...process.env, ANTHROPIC_API_KEY: tenantKey };
```

He passes `env` in the `query()` options and also keeps his own credentials out of the container.